Lucas is a data engineer at a sports-analytics company whose Claude work runs through Google Cloud. An abandoned experiment left a collection of agent memories that he wants gone, and he would like to use the gcloud sign-in he already has.

On Google Cloud (Anthropic managed), the beta Delete a Memory Store request looks like this:

```bash
curl https://claude.googleapis.com/v1/projects/$ANTHROPIC_GOOGLE_CLOUD_PROJECT/locations/global/workspaces/$ANTHROPIC_GOOGLE_CLOUD_WORKSPACE_ID/invoke/v1/memory_stores/$MEMORY_STORE_ID \
    -X DELETE \
    -H 'anthropic-version: 2026-10-21' \
    -H 'anthropic-beta: agent-memory-2026-07-22' \
    -H "Authorization: Bearer $(gcloud auth application-default print-access-token)"
```

The URL carries the project, the `global` location and the workspace ID, followed by `/invoke/v1/memory_stores/` and the store's `memstore_...` ID. The bearer token is produced inline by `gcloud auth application-default print-access-token`. Lucas gets no second chance with this command: deleting a memory store also deletes all its memories and memory versions, and it can't be undone.